`estimate_tokens(text)` is a small Python helper in the Claude Cookbook's session memory compaction recipe (January 2026), a recipe about managing long Claude conversations. It takes a string and returns its character length integer-divided by 4, which assumes 1 token per 4 characters. Its docstring calls this a rudimentary estimation, so the result is an approximation and not an exact token count.

```python
def estimate_tokens(text: str) -> int:
    """Rudimentary token estimation: 1 token per 4 characters."""
    return len(text) // 4
```